Will anyone be warned before a Claude API key runs out? Under the key expiration feature of July 8, 2026, which covered API keys and Admin API keys, Anthropic emailed the key's creator in advance when the key had a lifetime of at least 7 days. A key set to last three days fell below that threshold. To look up expirations programmatically, an organization could call List API Keys in the Admin API and read `expires_at` on each key.